**Q&A: The NVIDIA BioNeMo Agent Toolkit plugin**

*I saw a BioNeMo plugin while browsing Claude's plugin marketplace. That's one Anthropic built itself, right?*

No. The NVIDIA BioNeMo Agent Toolkit is listed in the Claude plugin marketplace on claude.com, but its listing names NVIDIA BioNeMo as the maker. Anthropic's name appears on the listing in a different role: the plugin carries the label "Anthropic verified". Those are two separate pieces of information. NVIDIA BioNeMo made the toolkit, and the marketplace listing marks it as verified by Anthropic. The listing is at claude.com/marketplace/plugins/nvidia-bionemo-agent-toolkit.